`https://aws-external-anthropic.{region}.api.aws` is where Admin API requests for telemetry destinations go on Claude Platform on AWS. A telemetry destination names the OTLP endpoint that receives OpenTelemetry spans from the API. Each request is signed with your AWS credentials, and your IAM policy decides who can manage destinations. The Region also limits scope: a request can include only workspaces that belong to your AWS account in the Region it is sent to.